**What can go in `version` when a Messages request references a Skill? I'm new to this codebase, and its config is full of timestamp-looking version strings from the Skills beta.**

A Skill reference in the `container` parameter of a Claude Messages API request takes a version ID, the word `latest`, or, for Anthropic Skills only, the catalog version. Those timestamp strings are epoch-microsecond versions from the `skills-2025-10-02` beta. When you migrate off that header, swap each stored one for the version's `id` or for `latest`. In Python:

```python
container = {
    "skills": [
        {
            "type": "custom",
            "skill_id": "skill_01AbCdEfGhIjKlMnOpQrStUv",
            "version": "skver_01AbCdEfGhIjKlMnOpQrStUv",
        }
    ]
}
```

Prefer the ID in production, because `latest` picks up any version uploaded in the workspace immediately.